**Capacity planning for 50 endpoint checks**

*Two quick ones on programmatic tool calling: whose pricing applies, and is there a separate rate limit pool?*

Pricing first: programmatic tool calling on the Claude API, where Claude calls your tools from code in a code execution container (`code_execution_20260120` or later), uses the same pricing as code execution.

There is no separate pool. Programmatic tool calls fall under the same rate limits as regular tool calls, and each call made from code execution is counted individually. A script that checks 50 endpoints with one tool call apiece therefore counts as 50 tool calls toward those limits, even though all of them happen within a single code execution. Plan capacity by the number of tool calls, not the number of scripts.